**Escape won't close the side panel**

A paralegal has finished reading a draft that Claude opened beside her conversation. She tabs to one of the buttons along the top, presses Escape, and the draft stays on screen.

The result depends on focus, meaning the place where the next key press goes. Escape closes the Claude artifact panel only when focus is on the panel itself. While focus sits on one of the header's buttons, Escape acts on that button instead.

From inside the artifact, she presses Escape repeatedly until focus reaches the panel, which a screen reader announces as "Artifact panel" followed by the title. One more Escape closes the panel, and focus returns to where she opened the artifact, or to the message box. This applies to artifacts opened from a conversation; one opened on its own page from the Artifacts tab has no panel to close.